Suppose an MCP (Model Context Protocol) server needs just one non-sensitive value from the user, their GitHub username. It can ask the client to show a form with a single text field by declaring one property, `name`, of type `"string"` and marking it as required:

```json
{"mode": "form", "message": "Please provide your GitHub username", "requestedSchema": {"type": "object", "properties": {"name": {"type": "string"}}, "required": ["name"]}}
```

This object goes in the `params` of an `elicitation/create` request. In the 2026-07-28 MCP specification, its shape is called `ElicitRequestFormParams`.